A workspace's `allowed_inference_geos` list is what an agent's `inference_geo` pin is compared with in Claude Managed Agents (beta). The API makes the comparison at three points: when the pin is set, when a session is created from the agent, and on every turn of that session. Should the list change so that it excludes the pinned geo, the agent can't start new sessions, and sessions already running refuse further turns. A pin that was allowed when it was set gets no exemption, because workspaces rely on these checks for compliance and data residency.